**Which tools come with the Diffit plugin for Claude?**

Two tools are named on Diffit's Claude marketplace listing:

- `create_resource`
- `get_resource_status`

They appear under a "Tools" heading on the plugin's page on claude.com, by name only. Both names refer to a resource, which is the listing's word for the classroom material that Diffit generates when a user asks Claude for something. Editing a resource, adding activities, printing and exporting are described separately in the listing, as things the user does after opening the resource in Diffit.